An operations manager has a summary of a supplier's contracts produced with Claude, and she wants to forward it to the CEO as the final word on what the company has signed. The skill that produced it says otherwise. The vendor-check skill of Anthropic's Legal Productivity Plugin (in the anthropics/knowledge-work-plugins repository) states: "This command assists with legal workflows but does not provide legal advice." It adds that "Agreement status reports should be verified against original documents by qualified legal professionals." The step before forwarding is to have counsel compare the report with the original agreements. The report helps with this, because its Agreement Summary gives the location where each executed copy is stored.